A device-management script at a regional grocery chain opens a "reinstall Claude Desktop" ticket for any laptop whose Cowork transcripts contain empty turns. Its author assumes those machines failed to record something.

The script reads more into the response than it says. In the Compliance API local session messages endpoint (Claude Enterprise only), these turns have `provenance.type` `content_unavailable` and `provenance.reason` `not_captured`. That reason states only that no content is available for the turn. It is no proof that a record was never stored. Content that Anthropic's data-handling policies withhold from the Compliance API gets the same reason, and this also applies to single turns inside a session that was otherwise captured.

The script should log these turns as unavailable and stop inferring a cause. An unusable customer-managed key is the one exception: it produces 503 Service Unavailable instead.